**Q: A colleague named our Foundry deployment `triage-bot` when she set up Claude Sonnet 5.6. What do I put in `model`?**

Send `triage-bot`. Claude in Microsoft Foundry reads `model` as the name of a deployment, which is the model instance you call through the API. A deployment takes the model ID as its name by default, so `claude-sonnet-5-6` is right when nobody changed it. Teams pick custom names in the Foundry portal to keep separate configurations, versions, or rate limits, and requests to such a deployment must carry the custom name. With the Python SDK:

```python
import os
from anthropic import AnthropicFoundry

client = AnthropicFoundry(
    api_key=os.environ.get("ANTHROPIC_FOUNDRY_API_KEY"),
    resource="example-resource",
)

message = client.messages.create(
    model="triage-bot",
    max_tokens=1024,
    messages=[{"role": "user", "content": "Hello!"}],
)
```